**Does Claude call several tools at once on its own, or do I have to turn that on?**

I'm starting with tool use on the Claude API and can't find a switch for parallel calls.

**Answer:** You don't need to enable anything. Claude 4 and later models make parallel tool calls by default when a request benefits from multiple tools. "Parallel" here means that one assistant response contains several `tool_use` blocks, for example a weather lookup and a time lookup for two cities. If you want this to happen more often, targeted prompting raises the likelihood of parallel calls, and that holds for all Claude models. The prompting can go in the system prompt or in an individual user message.